**Decision guide: start from the geography, then pick an endpoint type on Claude in Amazon Bedrock**

Use these questions to settle Messages API routing on `bedrock-mantle`.

**Does it matter where requests are served?** If not, choose the global endpoint. It routes dynamically across all available regions for maximum availability and adds no pricing premium. A regional endpoint exists for data-residency requirements: it resolves to the one AWS region you name and costs 10 percent more than global.

**Do you want several regions inside one geography?** Use an Amazon Bedrock inference profile, which routes across multiple regions within a geography. There are four, and each region below offers the global endpoint too.

| Profile | Regions |
| --- | --- |
| US | `ca-central-1`, `us-east-1`, `us-east-2`, `us-west-1`, `us-west-2` |
| EU | `eu-central-1`, `eu-central-2`, `eu-north-1`, `eu-south-1`, `eu-south-2`, `eu-west-1`, `eu-west-2`, `eu-west-3` |
| JP | `ap-northeast-1`, `ap-northeast-3` |
| AU | `ap-southeast-2`, `ap-southeast-4` |

**Is your region missing from that table?** Ten regions have global as their only endpoint type:

- Africa and the Middle East: `af-south-1` (Cape Town), `il-central-1` (Tel Aviv), `me-central-1` (UAE)
- Asia Pacific: `ap-northeast-2` (Seoul), `ap-south-1` (Mumbai), `ap-south-2` (Hyderabad), `ap-southeast-1` (Singapore), `ap-southeast-3` (Jakarta)
- The Americas: `ca-west-1` (Calgary), `sa-east-1` (São Paulo)

Canada deserves a second look. Canada (Central), `ca-central-1`, offers both Global and US, while Calgary offers Global alone.